**We generate long reports, so output dominates our bill. I remember $50 per million for Fable. Still right?**

That figure belongs to Claude Fable 5.1 and Claude Mythos 5.1. On Claude Fable 5.2 and Claude Mythos 5.2, standard output costs $40 USD per million tokens. Batch processing brings it down to $20 per million, and fast mode raises it to $80 per million.

Take 3 million output tokens as an example. On either 5.2 model they cost $120 at the standard rate, $60 with batch processing, or $240 with fast mode. At the standard rate on Claude Fable 5.1 or Claude Mythos 5.1, they cost $150.